**The `/claude-api user-profiles` subcommand**

`/claude-api user-profiles` is a Claude Code subcommand that adds user profiles to your code. User profiles are how requests to Claude get attributed to end customers. The code that the subcommand writes places each user profile ID where your cloud platform expects it. Its work stops at the code: the subcommand doesn't link accounts, projects, or organizations, so any link that the platform requires remains your job.